Pinning an MCP tool list (beta) and defining tools inline were both added to the Anthropic Go SDK on 2026-09-22, in release 1.75.0, which also brought the model `claude-opus-5-5`. A new thinking type followed on 2026-09-28 in release 1.76.0 under the name `between_tools`, and that release introduced the model `claude-sonnet-5-5` as well.